The Fax.Plus plugin for Claude supports three activities named in its marketplace listing: sending faxes with attachments, checking delivery status and viewing received faxes. All three happen through natural conversation, meaning that the user asks Claude in ordinary language. Fax.Plus lets the user manage fax communications directly from Claude, so there is no need to switch to another app.